An unwanted operation in Claude Code can either be let through with a message or be prevented outright. In the hookify plugin from Anthropic's claude-plugins-official repository, these two outcomes are the action types `warn` and `block`. A rule that specifies neither falls back to `warn`, so preventing an operation requires writing `action: block` in the frontmatter. The `/hookify` command has Claude offer the user this choice as "Just warn" or "Block operation".